Lucia typed a download filename into her release script by hand, using the processor name her machine reports, `x86_64`. She is not sure it matches how the publishing tool's files are named.

The example GitHub Actions workflows for the MCP Registry (currently in preview) compute the `mcp-publisher` archive name instead. The `os` value is `uname -s` in lowercase. The `arch` value is `uname -m`, with `x86_64` mapped to `amd64` and `aarch64` mapped to `arm64`:

```bash
os="$(uname -s | tr '[:upper:]' '[:lower:]')"
arch="$(uname -m | sed 's/x86_64/amd64/;s/aarch64/arm64/')"
archive="mcp-publisher_${os}_${arch}.tar.gz"
base_url="https://github.com/modelcontextprotocol/registry/releases/download/${MCP_PUBLISHER_VERSION}"

curl --fail --location --silent --show-error --output "$archive" "$base_url/$archive"
curl --fail --location --silent --show-error --output "$archive.sigstore.json" "$base_url/$archive.sigstore.json"
```

Two files come down from the release pinned in `MCP_PUBLISHER_VERSION` (`v1.8.1` in the examples): the archive and its Sigstore bundle, which is used to verify the archive before extraction.